**The List Events URL on Claude Platform on AWS**

List Events, the Claude Managed Agents beta operation that returns a session's events, has its own host on Claude Platform on AWS. The hostname begins with `aws-external-anthropic`, includes the AWS region, and ends in `api.aws`:

```
https://aws-external-anthropic.$AWS_REGION.api.aws/v1/sessions/$SESSION_ID/events
```

`$AWS_REGION` is the region and `$SESSION_ID` is the session's ID. The path, `/v1/sessions/{session_id}/events`, is the same one used at `api.anthropic.com` on the Claude API.